Tomasz handles outreach for an engineering consultancy. The firm has just published a report, and he wants to announce it on the company's LinkedIn presence and on Threads, then answer anyone who responds on Threads. He needs to know which post formats are open to him.

Windsor.ai for Social Media, a Claude marketplace connector for organic social content, supports both platforms with slightly different options. On LinkedIn Pages, it publishes text, link and image posts, and it uploads images. On Threads, it publishes text and image posts as well as replies. Tomasz can therefore share the report as a link post on the firm's LinkedIn Page, announce it with a text or image post on Threads, and publish replies there. Per the connector's listing, Claude has him confirm each change before it runs.